**Questions and answers: `zod` and tool inputs in the MCP TypeScript SDK**

*Why does an MCP server for Claude install `zod`?*
The SDK relies on `zod` to describe the inputs of a tool, which is a function that the server offers to Claude. Claude's MCP server quickstart has exactly two dependencies and installs both in one command:

```bash
npm install @modelcontextprotocol/sdk zod
```

*Must the project be written in TypeScript?*
No. Despite its name, the SDK also works from plain JavaScript, and the quickstart's server is a JavaScript file.

*Which versions are known to work?*
The quickstart was verified against `@modelcontextprotocol/sdk@1.30.1` and `zod@4.6.5`. The command `npm ls --depth=0` lists the two packages with the versions you received.

*Where do the `zod` fields go?*
They form the `inputSchema` object, which sits beside `title` and `description` in the second argument of `server.registerTool(name, { title, description, inputSchema }, handler)`. The `roll_dice` tool declares these inputs:

```js
inputSchema: {
  sides: z.number().int().min(2).max(100).describe('Number of sides per die (2-100)'),
  count: z.number().int().min(1).max(10).default(1).describe('How many dice to roll (1-10)'),
},
```

*What does the client learn from that schema?*
It learns each input's type, range and default. For `sides`, the chain `.number().int().min(2).max(100)` specifies an integer from 2 up to 100. For `count`, the range is 1 to 10, and `.default(1)` makes the input optional with a fallback of one die.

*Does the schema tell Claude when to use the tool?*
That role belongs to the tool's `description`, the text Claude reads to decide on a call. The schema covers the values to send, which the handler then receives as `async ({ sides, count }) => {...}`.